**Q: I'm new to Claude for Outlook. Will it pop up a warning when I hit Send if something looks off, like a wrong recipient?**

No. Claude for Outlook does not use Smart Alerts, the Outlook feature associated with warnings at the moment you select Send. As a result, the add-in does not check, warn about, or hold a message or a meeting invite when you send it.

To get a check, ask for it first. While the draft is still unsent, ask Claude to review it, for example: "Review this reply before I send it." Read the feedback, make your changes, look over the recipient list yourself, and then select Send.